# Code review: a request-logging handler for the Anthropic C# SDK

The pull request upgrades the `Anthropic` package to 13.10.0 and leaves this fragment of a custom HTTP handler, which logs outgoing bodies, untouched:

```csharp
if (request.Content is StringContent content)
{
    var bytes = await content.ReadAsByteArrayAsync();
    Console.WriteLine(Encoding.ASCII.GetString(bytes));
}
```

**Comment 1: the type test.** Release 13.10.0 (2026-11-17) switched the body that handlers see from `StringContent` to `ByteArrayContent` in order to cut memory allocation per JSON request. The type change left bytes and headers alone, but this branch tests for the old type and will stop logging.

**Comment 2: the ASCII assumption.** That release also dropped `\uXXXX` escaping for `+`, `<`, `>`, `&`, `'`, backticks and most non-ASCII text, which saves memory on large image and PDF requests. The JSON carries the same meaning, yet the handler now gets non-ASCII UTF-8 bytes. Decode them as UTF-8:

```csharp
if (request.Content is ByteArrayContent content)
{
    var bytes = await content.ReadAsByteArrayAsync();
    Console.WriteLine(Encoding.UTF8.GetString(bytes));
}
```

**Comment 3: do not assume every body is unescaped.** In 13.10.0, any body that the SDK rewrites kept its escapes. That applied to requests through `AnthropicVertexClient` and `AnthropicBedrockClient`, and to some requests through `AnthropicBedrockMantleClient` and `BetaRefusalFallbackHandler`. Version 13.19.0 (2026-12-09) later stopped the escaping in bodies that `BetaRefusalFallbackHandler` rewrites. Tests on logged bodies should compare parsed JSON rather than literal text, so that both forms pass.

**Comment 4: snapshot tests.** Snapshots taken from `GetRawText()` on models and unions follow the new unescaped form and need regenerating. Snapshots taken from `ToString()` were not affected by 13.10.0.